A shell script can get a JSON description of a Claude model, with the fields `id`, `display_name`, `max_input_tokens` (context window), `max_tokens` (output limit) and `capabilities`, from a single `curl` command. It needs an API key in `ANTHROPIC_API_KEY` and the version header set to `2026-10-21`. For Claude Opus 4.8, the call to the Claude Models API looks like this:

```bash
curl https://api.anthropic.com/v1/models/claude-opus-4-8 \
  -H "x-api-key: $ANTHROPIC_API_KEY" \
  -H "anthropic-version: 2026-10-21"
```